**Reading `evaluated_permission` on tool-use events (Claude Managed Agents)**

`evaluated_permission` appears on tool-use events in a Claude Managed Agents session and tells the client whether a confirmation is needed. The value to test for is `ask`. It means that the tool call is paused and will remain so until the client sends a `user.tool_confirmation` event. Runtime code checks the field on each tool-use event as it arrives, because the wait is indefinite and, without async tools, it also holds up new messages.